Setting up a moving company's quote assistant, a developer wants Claude to pull in tools only when a customer's question calls for them. He has one long dated identifier in his notes and two fields to fill.

The feature is the tool search tool on the Claude API, available on Claude 4.5 and later models, including `claude-opus-5-6`. Its entry in `tools` carries the date in `type` and leaves it out of `name`. He picks a variant. For regex patterns:

```json
{
  "type": "tool_search_tool_regex_20251119",
  "name": "tool_search_tool_regex"
}
```

For natural language queries with BM25:

```json
{
  "type": "tool_search_tool_bm25_20251119",
  "name": "tool_search_tool_bm25"
}
```

His packing and truck scheduling tools can take `defer_loading: true`, the flag that holds a tool out of Claude's context until a search finds it. That flag must never go on the search tool's own entry.